Where does the mail password go if the settings file of a self-hosted Claude Managed Agents server has a `username` line but nothing for the secret? It goes in the server's environment, under the name `CMA_MAIL__PASSWORD` (two underscores after `MAIL`). When the SMTP server accepts mail without a sign-in, skip the variable entirely and take `username` out of the `mail` section.